**We have a new hire who hasn't joined our Claude Enterprise org yet. Can't I just add them to the Engineering group now so it's ready on day one?**

The Admin API's add-group-member endpoint won't do it, since it accepts only existing organization members and returns 404 otherwise. Pass `rbac_group_ids` when you create the invite with `POST /v1/organizations/invites`, and the groups are assigned when the person accepts. In the Python SDK:

```python
client = anthropic.Anthropic()

invite = client.organization.invites.create(
    email="newhire@example.com",
    role="managed",
    rbac_group_ids=["rbac_group_01UvWxYzAbCdEfGhIjKlMn"],
)
```

The key needs `write:members`, plus `write:rbac_groups` when `rbac_group_ids` is non-empty or `role` is `managed`. Organizations whose identity provider provisions users automatically (JIT or SCIM) cannot create invites through the API.